**Q: I'm new to building agents with the Claude API. I'd love for my assistant to remember that a user likes short bullet-point answers, even when they come back next week. Would summarizing the chat do that?**

Summarizing the chat is compaction, which condenses a long conversation so that the agent can continue. For learning user preferences across sessions, the memory tool is the one worth trying first. With it, the agent writes notes to persistent external storage, so a preference doesn't have to stay in the active context to survive.

Two things need attention. One is your policy on PII (personally identifiable information) and sensitive data, since the agent is storing information about users. The other is stale preferences: if the user changes their mind and now wants long answers, the old note may still be there.